**Q: How does the TRES reconciliation gaps dashboard abbreviate numbers and show signs?**

The `tres-recon-gaps` skill, part of the TRES Finance plugin for Claude Code, sets separate conventions for fiat values and token quantities:

```js
// Fiat values
≥ $1M  → "$X.XXXM"
≥ $1K  → "$X.XXK"
< $1K  → "$X.XX"

// Token quantities
≥ 1B   → "X.XXXB"
≥ 1M   → "X.XXXM"
≥ 1K   → "X.XXXK"
< 1K   → up to 6 significant figures, trim trailing zeros
```

Fiat thousands get two decimals, whereas token thousands get three. A positive gap carries a "+" prefix, and a negative gap uses the true minus sign "−" rather than a hyphen. Absolute values, such as the on-chain balance and the calculated balance, are written with no sign.